A reviewer who compares the versions of an agent but never edits it can work under `roles/claude.viewer` on Claude Models on Google Cloud (Anthropic managed). The call `GET /v1/agents/{agent_id}/versions` depends on `agents.get`, an IAM permission that the Viewer role shares with User and Admin. Once that person has to add an agent with `POST /v1/agents` or modify one with `POST /v1/agents/{agent_id}`, the required permissions become `agents.create` and `agents.update`. The predefined roles that supply them are `roles/claude.user` and `roles/claude.admin`.